The **Access to Google data** choice in the Google Admin console sets what the Claude Console app of Claude Models on Google Cloud (Anthropic managed) may reach. **Specific Google data** confines it to the scopes the administrator specifies. **Limited** permits unrestricted Google services only and suits an organization that restricts none. **Trusted** opens all Google services, restricted and unrestricted alike. Reserve **Trusted** for cases where neither other level can be used, since it doesn't hold the app to the scopes the Claude Console requests.